Hold off on creating user profiles until your account team has told you which requirements apply. That order of steps matters in one specific case: you offer Enterprise Frontier Safeguards (EFS) to your own customers, you do it through a cloud platform, and the offering is classified as non-promptable rather than promptable. The cloud platforms covered by this rule include Claude Platform on AWS.